Repeated approval prompts in Claude Code's auto mode behind a gateway don't go away when you acknowledge the classifier charge notice ("this session isn't eligible") with **Enter**. They come from server-side checks not reaching the session while the API refuses Claude Code's fallback classifier requests. Claude Code may suggest moving to another permission mode, and the one it offers comes without any safety check: accept edits mode.